**Q: Over time our prompts collected a bunch of tricks to help older Claude models read charts and diagrams. Keep them for Claude Opus 5 or toss them?**

Re-validate them before deciding. Claude Opus 5 is strong on chart, document, and diagram understanding, and also on UI and frontend visual replication, meaning reproducing the look of an interface. Prompt-side vision workarounds that were tuned for prior models might no longer be needed.

"Might" is the operative word, so test each trick instead of assuming either outcome. For example, run your chart-reading cases on Claude Opus 5 with and without a given workaround, and keep it only if the results show that it still helps.